Someone who finishes setting up Claude Models on Google Cloud (Anthropic managed) and opens the Claude Console to make an API key can't do so for the new Anthropic organization. API keys play no part in this offering, which authenticates with Google access tokens. Its SDK client also disregards three environment variables if they are set: `ANTHROPIC_API_KEY`, `ANTHROPIC_AUTH_TOKEN`, and `ANTHROPIC_BASE_URL`.